The system prompt of the Claude Managed Agents × CopilotKit finance assistant is the prose of a Markdown file, `agents/financial-assistant.md`, and the agent's configuration sits in the frontmatter of that same file. Its container is described separately in `environments/financial-assistant.yaml`. Turning these two files into persistent resources, one agent and one container, is the job of the `ant apply` command.